**Q: I got pulled away partway through setting up the litigation-legal plugin. What happens when I run `/cold-start-interview` again?**

It depends on the state of your practice profile. The `cold-start-interview` skill in anthropics/claude-for-legal first reads `~/.claude/plugins/config/claude-for-legal/litigation-legal/CLAUDE.md` and tells Claude to handle four cases:

- If the file doesn't exist, the interview starts.
- If it contains `<!-- SETUP PAUSED AT: -->`, Claude greets you and offers to resume from that section.
- If it has `[PLACEHOLDER]` markers but no pause comment, the template was never completed, so Claude offers to start fresh or resume where the placeholders begin.
- If it is fully populated, it counts as already configured and isn't overwritten unless you pass `--redo` or Claude asks you first.